`Get` and `Update` on `client.Beta.Organization.Users` are beta methods of the Anthropic Go SDK that work on a single organization user. `Get` sends GET /v1/organizations/users/{user_id} and needs only a context and the user ID, with no params struct. `Update` sends POST to the same path and adds a third argument of type `anthropic.BetaOrganizationUserUpdateParams`. The result type is identical for both: `(*anthropic.BetaOrganizationUser, error)`.

```go
client.Beta.Organization.Users.Get(ctx context.Context, userID string) (*anthropic.BetaOrganizationUser, error)
client.Beta.Organization.Users.Update(ctx context.Context, userID string, body anthropic.BetaOrganizationUserUpdateParams) (*anthropic.BetaOrganizationUser, error)
```